**First steps of a Claude Managed Agents migration**

Migration to Claude Managed Agents (beta) opens with three steps. Create an environment with the networking and runtimes the agent needs. Port the system prompt and tool selection to an agent definition. Then replace the loop: `client.beta.sessions.create()` (`POST /v1/sessions`) creates a session, and `client.beta.sessions.events.stream()` (`GET /v1/sessions/{session_id}/events/stream`) streams its events. In Python, with `agent` and `environment` already created:

```python
session = client.beta.sessions.create(
    agent={"type": "agent", "id": agent.id, "version": agent.version},
    environment_id=environment.id,
)

with client.beta.sessions.events.stream(session.id) as stream:
    for event in stream:
        print(event.type)
```